**Q: We've run pattern-based scanners for years and the team is worn out by bogus alerts. What does the Claude Code Security Reviewer claim to do differently from traditional SAST?**

The README of anthropics/claude-code-security-review, the repository for this GitHub Action, makes two claims that bear on your problem under the heading "Benefits Over Traditional SAST" (SAST meaning static application security testing). The first is contextual understanding: the reviewer "understands code semantics and intent, not just patterns." The second is lower false positives: its AI-powered analysis reduces noise by understanding when code is actually vulnerable. Both are the README's own claims about the tool. The action also runs a separate false positive filtering step, which removes low-impact or false-positive-prone findings before results are posted as PR comments.